**The tool usage flow in the Claude API**

The tool usage flow is the five-step pattern for letting Claude use a tool, which is a function described to Claude by a JSON schema.

1. Send the user message with the tool schema to Claude.
2. Receive an assistant message with a text block and a tool use block.
3. Extract the tool information and execute the actual function.
4. Send the tool result back to Claude along with the complete conversation history.
5. Receive the final response from Claude.

Each step requires careful handling of the message structure so that Claude has the full context.